`anthropic-version` errors on Anthropic's Compliance API fall into two cases. When the header is present but empty, or names a version that is not available, every endpoint answers with a 400 `invalid_request_error`. When the header is left out entirely, behavior splits: some endpoints return that same 400, and the others process the request as version `2023-06-01`. Sending an available version such as `2026-10-21` on each request avoids both cases.